# Marketplace sources in Claude Code

A plugin marketplace is a catalog that Claude Code installs plugins from. You register one by giving Claude Code its source, meaning the place where the catalog lives: a git repository, a URL, or a local path. Inside a running session the command is `/plugin marketplace add <source>`, and from the shell it is `claude plugin marketplace add <source>`. A successful add makes the marketplace appear in `/plugin marketplace list`.

Claude Code recognizes four ways of writing a source:

| Form | Shape |
| :- | :- |
| GitHub shorthand | `owner/repo` |
| Web URL | starts with `https://` or `http://` |
| SSH URL | `user@host:path` |
| Local path | starts with `./`, `../`, `/`, or `~` |

Text that fits none of these is rejected with `Invalid marketplace source format` or `That isn't a marketplace source`. Both add commands can give this reply, and so can `claude plugin install <plugin> --marketplace <source>`.

A marketplace's name is not its source. The bare name `claude-plugins-official` matches no accepted form, and neither does the bare hostname `marketplace.anthropic.com`. Either of these lines adds the official marketplace correctly:

```text
/plugin marketplace add anthropics/claude-plugins-official
/plugin marketplace add https://github.com/anthropics/claude-plugins-official.git
```

The shorthand has the narrowest rules. It works for GitHub only and must obey GitHub's naming rules, so a hostname or an extra path segment breaks it. Both `github.com/owner/repo` and `gitlab.example.com/group/project` are refused with `'<source>' is not a valid GitHub owner/repo shorthand`. In that case, choose the form by where the marketplace is hosted: the full clone URL for a repository on any host, the `https://` URL for a hosted `marketplace.json` file, and `./path` or an absolute path for a local checkout.